An events company's seating-and-catering planner shows a list of working agents, and it always has one more row than the number of helpers. The developer also wants to group the rows that belong to a bulk job.

The list comes from a Claude Managed Agents (beta) multiagent session, where every agent runs in its own thread. Each `SessionThread` object carries `id`, `status`, `agent`, `parent_thread_id`, `workflow_run_id`, `archived_at`, and optional `stats` and `usage`. The `status` is `running`, `idle`, `rescheduling` or `terminated`.

The extra row is the primary thread, the coordinator's session-level stream. It is included in the thread list, and its `parent_thread_id` is null, so filtering on that field removes it. For grouping, `workflow_run_id` is null except on the threads of a dynamic workflow run, the agent's mechanism for bulk work. Since `stats` and `usage` are optional, each row should tolerate their absence.